**Q: Month-end close in TRES. Where do I start?**

Start with Ledger Reconciliation (`RECONCILIATION_LEDGER`). That is the recommendation of the `tres-report-advisor` skill in the TRES Finance plugin for Claude Code, because the report's Summary tab gives a one-glance pass/fail. Ledger Reconciliation compares on-chain data with the books. If you need only quantity movement and can skip that on-chain comparison, the skill says Asset Roll Forward (`ASSET_ROLL_FORWARD`) is simpler. If the close also requires cost basis movement, add Cost Basis Roll Forward (`COST_BASIS_ROLL_FORWARD`), which tracks cost basis from opening to closing.